An operations engineer named Tunde worries about any summary job that runs while nobody is watching. If it cannot reach a channel, will it just say that nothing happened? Will it repeat yesterday's items?

The Managed Agents: Daily Brief quickstart in Anthropic's claude-quickstarts repository was designed with those failures in mind. The agent, which posts a weekday brief of Slack channels and GitHub pull requests, has run steps meant to fail well unattended. It keeps per-source bookmarks and a ledger against repeats. When a source could not be read, it is reported as unreadable rather than as a quiet day, so Tunde can tell a failed read from real silence.

Memory is split in two as well: a read-only preferences store sits next to a read-write state store.